**Trying a Claude plugin that is not yet in a repository**

While a Claude plugin still exists only as a folder on your machine, you may want to see how its skills (workflow instructions for Claude) and commands (named actions) behave. Claude Code can launch with the plugin loaded straight from that local folder, which makes a trial possible before any push. The option that does this is the `--plugin-dir` flag:

```
claude --plugin-dir
```